A site reliability engineer had her Python agent draft a database migration proposal, and her manager signed off on it this morning. She expected the agent to continue into the work, yet it halted right after writing the proposal.

That halt is how plan mode in the Claude Agent SDK works. An agent started with `permission_mode="plan"` creates a plan, executes nothing, and stops. Execution takes two further steps:

1. Review the saved plan. In the Claude Cookbook chief of staff notebook, saved plans are the files matching `chief_of_staff_agent/plans/plan_*.md`.
2. If the plan is approved, send a new query with `continue_conversation=True` and remove `permission_mode="plan"`.

The engineer has finished the review, so she needs the second step. Both changes belong to it: the new query continues the conversation, and the plan-mode setting has to be gone for the agent to execute.